**Q: Anthropic's docx skill unpacks Word files with a Python one-liner instead of `unzip`. I take it that's a deliberate safety choice?**

Yes. `unzip` restores symlinks, and the skill treats a docx from external parties as untrusted, so it extracts with Python's `zipfile`. The editing workflow runs like this:

```bash
python3 -c "import sys,zipfile; zipfile.ZipFile(sys.argv[1]).extractall('unpacked')" doc.docx
python scripts/merge_runs.py unpacked/
# edit unpacked/word/document.xml in place
(cd unpacked && rm -f ../out.docx && zip -XrDy ../out.docx .)
```

`merge_runs.py` coalesces fragmented text runs so phrases can be found. Edits to `word/document.xml` happen in place, with no reformatting or pretty-printing. A legacy `.doc` file must be converted before any of this, using `python scripts/office/soffice.py --headless --convert-to docx file.doc`.